Two attempts at one test case can produce two grades, two transcripts and two usage records, so the author of an eval for a Claude-powered app has to choose which of them the results will show. The question comes up whenever the runner, the program that executes and grades the cases, is permitted to try a failed case again. Settling it ahead of time as a defined rule is what giving the runner explicit case-retry semantics means.